A pull request that is already open before a developer has opened their laptop is the outcome promised in the description of one Code with Claude session, the one on building a proactive agent workflow with Claude Code. In that description, Claude Code first reads the developer's repository and then opens the pull request, acting as what the text calls a proactive teammate. The name for what makes Claude Code work this way is routines.